`chatway-connect-channels` is the skill in the WooCommerce Customer Support by Chatway plugin that links messaging channels to a Chatway inbox. It connects WhatsApp Business, Facebook Messenger, Instagram and email. The skill also checks which channels are already connected and explains the requirements of each channel. It is one of six skills that the plugin includes in the Claude marketplace.